**Q: What does "prefill" mean in the Claude Messages API? My history has assistant messages I wrote myself. Are those prefills?**

Only if one of them comes last. A prefill is text you author in an `assistant` message and place at the very end of `messages`. Claude picks up where that text stops and continues it. Hand-written `assistant` turns earlier in the array are ordinary conversation history.

```python
messages = [
    {"role": "user", "content": "What is Latin for ant? (A) Apoidea, (B) Rhopalocera, (C) Formicidae"},
    {"role": "assistant", "content": "The answer is ("},
]
```

Here the final message is a prefill. Developers use one to control the opening of a response, such as starting it in a fixed format or skipping a preamble. Prefills are accepted by Claude 4.5 and earlier models that aren't retired on your platform; all other models return a 400 error.